For a storage dashboard at a media agency on Claude Enterprise, a developer is designing a table of claude.ai project attachments and plans to make the size and checksum columns mandatory.

The Compliance API's List project attachments response has three top-level fields: `data`, `has_more` and `next_page`. In this example response, both entry types carry `id`, `created_at`, `filename`, `mime_type` and `type`. Only the `project_file` entry (a file upload) adds `size_bytes` and `md5`; the `project_doc` entry (a plain-text document) shows neither, so those columns should allow empty values.

```json
{
  "data": [
    {
      "id": "claude_file_01UaT9wBcDfGhJkLmNpQrSv7",
      "created_at": "2026-04-10T08:09:10Z",
      "filename": "dashboard_mockup_v1.pdf",
      "mime_type": "application/pdf",
      "size_bytes": 482133,
      "md5": "56367e4d2705cc9c025ad07424e944f0",
      "type": "project_file"
    },
    {
      "id": "claude_proj_doc_01YnT8sBcWvUtXzQpMkRfDgH",
      "created_at": "2026-04-10T08:09:11Z",
      "filename": "requirements.md",
      "mime_type": "text/plain",
      "type": "project_doc"
    }
  ],
  "has_more": false,
  "next_page": null
}
```